A hotel concierge bot on Claude Sonnet 5.5 hands guest chats to a partner tour operator, who continues them through its own, unlinked account. Every request succeeds, yet the operator's replies seem to start without the earlier reasoning.

The cause is account binding. Thinking blocks (the reasoning returned with a turn and replayed later) produced by Claude Sonnet 5.5 stay with the account that produced them, or one linked to it. When another account sends one, the API drops it before the model sees it and still completes the request.

Without the preserved-thinking beta header the drop is silent. With it, the Claude API and Google Cloud Vertex AI report:

```
{"type": "thinking_dropped", "reason": "organization_binding_mismatch", "path": ...}
```

To keep the reasoning, continue the chat from the producing account or a linked one.